Volunteers at an animal shelter type intake notes, and an app converts them into records with a required birth date. Most strays have no known birthday. The developer sees two symptoms on Claude Opus 5.6: some records contain a date nobody wrote, and others fail again and again despite retries.

The schema is the cause. With structured outputs or strict tool use, where the response must fit a schema, a required value that the source text lacks leaves Claude Opus 5.6 able to make one up or to miss the schema. Retrying might not help, since the note still has no date.

Change the schema so that absence is legal: make the birth date optional, or allow `null` for it. The prompt and schema also have to agree. If the prompt says to return `null` for an unknown date, the schema must permit `null` on that field.